**Analyzing a dataset versus reading it as text**

Pasting a CSV file into a message has Claude read the data as text. If the goal is data analysis or a chart, the Claude API offers a different path: upload the dataset with the Files API and hand it to the code execution tool. The handoff happens in the Messages API request, where the uploaded file's ID appears in a content block of type `container_upload`:

```json
{"type": "container_upload", "file_id": "file_011CNha8iCJcU1wXNR6q4V8w"}
```